Getting Claude Code working again after Claude Platform on AWS or the Mantle endpoint rejects a session token comes down to renewing the credential. With no refresh command configured, you renew it by hand, whether that is an SSO sign-in, access keys, an API key, or a proxy token. If you have `awsAuthRefresh` set, open a second terminal, run the command shown in the `AWS credentials expired or invalid` message (for example `aws sso login --profile myprofile`), complete the sign-in in the browser, and send your request again. A hint that the environment manages credentials means these steps don't apply.